**Handling refusals in a batch without server-side fallback**

Refused requests in a Claude API batch have their own retry procedure, because the API's automatic retry on another model (server-side fallback, in beta) isn't supported for batches. If a batch was rejected for attempting it, start with the 400 error text, which opens with `requests[{index}] (custom_id='{custom_id}')` and so gives both the position and the `custom_id` of the request at fault. Then strip the `fallbacks` field from the batch's requests and use the procedure for retrying refused batch requests in its place.